Who hosts a Microsoft Foundry deployment changes which models can operate webpages. Hosted on Anthropic, Foundry lists Claude Opus 5.6 together with Claude Fable 5.2, 5.1, and 5 and Claude Mythos 5.2, 5.1, and 5. Hosted on Azure, it lists none of those seven: both the Fable and Mythos families are absent, and so is Claude Opus 5.6. These lists describe Messages API support for the browser use tool, which a request enables with `browser_toolset_20260801`.